A head of product at a retail analytics firm, Fatima, is proud that her plan gets rewritten constantly. She sees it as proof that the team listens to the market. Her new operations lead is less sure and asks how many rewrites there have been this year. Nobody knows.

The roadmap-update skill in Anthropic's product-management plugin recommends tracking how often the roadmap changes. Its reason is that "Frequent changes may signal unclear strategy, not good responsiveness." The word is "may," so a high count is a warning sign to examine and does not settle the matter.

Fatima can begin counting each roadmap change, which the skill defines as a strategic reprioritization and separates from a scope adjustment, meaning normal execution refinement. A high count gives her grounds to check whether the strategy itself is clear.